**The tool use block and function execution**

A tool use block in a Claude API response is a set of instructions for the developer's code, stating which function to call and what parameters to use. In this flow, where the developer describes functions with JSON schemas in the `tools` parameter, the developer's own code executes the actual function. It extracts the tool information from the block, runs the function (for example "get_current_datetime"), and sends the tool result back to Claude along with the complete conversation history.